Pointing Claude API requests at the next Fable model takes one changed digit in the model string. A Python script that runs on Claude Fable 5.1 today contains this line:

```python
model = "claude-fable-5-1"
```

For Claude Fable 5.2, the final `1` becomes a `2`:

```python
model = "claude-fable-5-2"
```

The version is written with hyphens, so the full ID is `claude-fable-5-2`. After this edit, check history edits, model switches, computer use and the advisor tool, then rerun your evals, because some code that worked on Claude Fable 5.1 fails on the newer model.